# `anthropic.custom_tool_use get_weather` between two requests

`anthropic.custom_tool_use get_weather` is an example of the OpenTelemetry span for a custom tool run by the Messages tool runner, the Anthropic SDK helper that executes your tools. It falls between two `anthropic.messages.create` requests: the first ends when the model asks for the custom tool, and the second carries the tool's result. A server tool such as web search is placed differently, since the Claude API runs it inside one request's server span, between two model requests.